**Is it safe to run Anthropic's orchestration mode example on my laptop? I assume the bash tool is sandboxed.**

It is not sandboxed. In the Python orchestration mode example for the Claude API, which uses `claude-opus-5-6`, the bash tool executes commands that the model writes, and it executes them directly on your machine. The fan-out, in which the Workflow tool launches parallel subagents, adds to the exposure because several of those agents run at the same time. Pick a directory and an environment that you are comfortable exposing to model-written commands. If you plan to adapt the code for anything beyond local experimentation, add sandboxing first.